Crew leads at a rooftop solar installer run a small Python command each morning that should print one reply covering the local weather and the day's panel count. Its current version prints every step, which nobody reads.

In Claude's Python SDK, the tool runner (beta) executes tool calls and relays the results, and its `until_done()` method returns the final message directly. The functions `get_weather` and `calculate_sum` are tools defined with the `@beta_tool` decorator, type hints and docstrings.

```python
client = anthropic.Anthropic()
runner = client.beta.messages.tool_runner(
    model="claude-opus-5-6",
    max_tokens=1024,
    tools=[get_weather, calculate_sum],
    messages=[{"role": "user", "content": "What's the weather in Tucson? Also, what's 18 + 24?"}],
)
final_message = runner.until_done()
for block in final_message.content:
    if block.type == "text":
        print(block.text)
```

A message's content is a list of blocks, so the last loop checks `block.type` and prints only the text blocks.